**When both RNA and ATAC come from the same cells**

Some datasets are multiome, and others hold RNA and ATAC measured separately from the same cells. Two options are suggested for them: joint RNA+ATAC analysis with MultiVI, or weighted nearest neighbors, abbreviated WNN. A shared latent space also offers a way to carry labels over from the RNA data to the ATAC data. These suggestions appear in `atac_peakvi.md`, the PeakVI reference that Anthropic's bio-research plugin ships with its scvi-tools skill.